Monday's session saved `/memories/notes.txt`, and on Tuesday the same path arrives again with fresh content. Your handler, the code that runs memory operations, has two valid options: answer `Error: File /memories/notes.txt already exists`, which is the reference behavior, or replace the old content. Such repeat requests are expected because Claude is told that the command "creates or overwrites" a file. A successful write is confirmed with `File created successfully at: /memories/notes.txt`. The command in question is `create` in the Claude API memory tool.

```json
{"command": "create", "path": "/memories/notes.txt", "file_text": "Tuesday: timeline approved\n"}
```